**The opening prompt for a portfolio site in Claude**

A portfolio prompt for Claude has three parts. First, it tells Claude to build the site from the uploaded resume and project files. Second, it specifies design preferences, for example "sophisticated and editorial," along with things to avoid such as generic layouts, AI-looking gradients or too much symmetry. Third, it states that guidance on deployment is needed, for instance exact steps that require no coding knowledge.